A deployment, in Claude in Microsoft Foundry, is an instance of a Claude model that you call through the API. It lives inside a Foundry resource, the container for your security and billing configuration. The resource comes first, and you then create one or more Claude deployments within it. Deploying a model is the step that makes it available for API calls.